**I check meeting status by listing a user's Zoom meetings once a minute. That's a reasonable approach, isn't it?**

The partner-built Zoom plugin's rate-limiting guide, in Anthropic's knowledge-work-plugins repository, marks that exact pattern as one to avoid. It advises against polling for meeting status changes and recommends letting Zoom send webhook events to an endpoint of yours, which handles each event and replies with HTTP 200:

```javascript
// DON'T: Poll for meeting status changes
setInterval(async () => {
  const meetings = await zoom.request('GET', `/users/${userId}/meetings`);
}, 60000);

// DO: Receive webhook events
app.post('/webhook', (req, res) => {
  handleEvent(req.body);
  res.status(200).send();
});
```

For the details of building the webhook side, the guide refers readers to zoom-webhooks.